**How do I stop Claude Code from compacting my conversation while I'm away?**

Set `idleCompaction` to `false` in settings.json:

```json
{
  "idleCompaction": false
}
```

This switches off idle compaction, the feature in which Claude Code summarizes a terminal conversation of 200K tokens or more after about 54 minutes idle, shortly before the one-hour prompt cache expiry. The setting requires Claude Code 2.1.290 or later. If what you want is a different size threshold with the feature still on, `CLAUDE_CODE_IDLE_COMPACT_MIN_TOKENS` moves the 200K-token minimum, and it also needs version 2.1.290 or later.